**Are files in my old bucket still readable after a store change?**

*Experienced operator here. We run self-hosted Claude Managed Agents with the Files API preview backed by a bucket, and we're changing to a different store. Will files uploaded before the change still work?*

They will, on one condition: the server must still have access to the earlier bucket. Files stay in the store where they were first written, and the server can go on reading them from a previous bucket after you configure a new store. So keep the old bucket in place and leave the server's access to it intact. This holds for buckets only. When the earlier store is a directory, its files return a `500` error until the server is changed back to it.